**Tracking and pricing a consultation without its text**

To know when an agent asked a stronger model for help and what that cost, a developer does not need the words of the advice. In Claude Managed Agents, a beta behind `managed-agents-2026-04-01`, every advisor consultation is a short-lived thread with its own token usage. That thread, how its status changed, when it ran and what it used all stay observable even if Anthropic's policy withholds the advisor model's output. Such a consultation is called redacted, and monitoring built on thread data keeps working for it.